**Questions and answers about the InfoTrack plugin for Claude**

*Where is InfoTrack listed, and how is it added?*
It appears in the Claude marketplace at claude.com/marketplace/plugins/infotrack, under the description "Australian legal, property and compliance searches." The listing has an "Add to Claude" link for adding the plugin.

*Which workflows is it meant to support?*
The listing names three: due diligence, conveyancing and compliance. It says these workflows are powered directly within Claude by data from InfoTrack, which it describes as "authoritative, source-of-truth data."

*Are there tools that concern people and not organisations?*
Three tools with the `asic_mcp__` prefix name individuals. Two begin with the verb "order," `asic_mcp__order_individual_lookup` and `asic_mcp__order_individual_extract`, and the third is `asic_mcp__fetch_individual_extract_order`.

*Does the plugin include anything for reviewing contracts?*
It lists five contract review tools. `contract_review__create-contract-review` is named for creating a review. Status, result and report link each have their own tool: `contract_review__get-contract-review-status`, `contract_review__get-contract-review-result` and `contract_review__get-contract-review-report-link`. The fifth is `contract_review__get-contract-summary`.

*What task tools are listed?*
The InfoTrack plugin has three, named for listing, getting and cancelling: `list_tasks`, `get_task` and `cancel_task`.

*Is there any other tool without a group prefix like `asic_mcp__`?*
Alongside the task tools, the plugin lists `clear_client_reference`. Its name, like theirs, uses only single underscores.